**Must I finish my slow tool first because a server tool is queued?**

*New to async tools on the Claude Messages API. The response stopped with `tool_use`. It asks for my `run_tests` tool and a quick file lookup, and there's a server tool call without a result. Does that change how I reply?*

The usual procedure applies: put a `tool_result` for every `tool_use` block into one `user` message. The slow call's first result may be a running result, so the tests don't need to finish first:

```json
{
  "role": "user",
  "content": [
    { "type": "tool_result", "tool_use_id": "toolu_01", "status": "running", "content": "Tests started" },
    { "type": "tool_result", "tool_use_id": "toolu_02", "content": "config.yaml found" }
  ]
}
```

The API runs the pending server tool or MCP connector call when this request arrives. Add no user text, and don't hold a wait call.